**One call or two to get a flagged message and its sender?** I assume the content and the sender sit behind different endpoints.

One call. In the Safety Cases API (beta, part of the Compliance API), reading a flagged message by its `item_id` returns a single `compliance_review_item` object. The stored request and response are in `details.content`, and the sender that Anthropic recorded is in `actor`, which is `null` if none was recorded.

The same object locates the message with `item_id`, `organization_id`, `workspace_id`, and `user_profile_id`. It gives two times: `created_at`, and `content_expires_at` for when the message expires. It also has a `read_reason`, such as `{ "type": "safeguards_review" }`. The `item_id` comes from the `transcripts` list of the Safety Case, where Anthropic names the flagged messages that your team investigates.